**We log every response from Claude Sonnet 5.5, and long agent runs contain `thinking` blocks with nothing in them between tool calls. Is that a bug?**

No, that's the default behavior. Between tool calls, Claude Sonnet 5.5 writes notes meant for the user about what it just found and what it's doing next. A note longer than a sentence or two is returned as a progress-update `thinking` block, while a shorter remark stays an ordinary `text` block. At the default `thinking.display` setting, the text of a progress-update block is empty.

The practical effect is that a client rendering only `text` blocks can appear silent through a long agentic turn. It matters most in chat interfaces and other products where someone follows the model's work in real time.